**What decides a request after its Claude Tag host rule is removed**

When an entry that allowed or blocked requests to a host is taken out of a Claude Tag Bundle, the outcome for those requests passes to whatever else covers them. The removed entry no longer has a say in either direction. Such an entry is called a Bundle Domain, and the beta Claude Tag organization API removes it with a DELETE request to `/v1/organizations/claude_tag/bundles/{bundle_id}/domains/{domain_id}`, the endpoint named Delete Bundle Domain.